Greta cloned a new repository on Friday evening, launched Claude Code with her run-without-me settings, and closed the office door without looking at the screen. On Monday the session had done nothing. It was waiting at a startup dialog.

Her user settings in `~/.claude/settings.json` contained:

```json
{
  "permissions": {
    "denyInsteadOfPrompting": true
  }
}
```

This setting, which requires Claude Code v2.1.319 or later, denies tool calls that would otherwise wait on a permission prompt so that the turn continues. It doesn't remove every wait. Even with the value `true`, a Claude Code session can still wait on the workspace trust dialog and on project MCP server approval.

Greta needs to answer both before she leaves the session running. She starts Claude Code in the repository, responds to the trust dialog, answers the approval for any project MCP servers, and only then walks away.